Picture an MCP tunnel in Claude Enterprise with one added Docker Compose host, where a second install with a new certificate option has just passed its tool call test. That host remains on the certificate authority (CA) of the first install. To move it, use the host's own name and directory, remove it, and then add it back from the second install, which now serves as the new first host.